`--dry-run` is a flag of `ant apply`, the `ant` CLI command (version 1.30.0 or later) that creates and updates Claude API resources from files. With the flag, the command prints the detailed plan and exits without changing anything. The detailed plan contains the fields of each new resource and a field-by-field diff of each update.

```bash
ant apply --dry-run
```